**A tool result is timestamped while an earlier-looking message isn't**

In a busy Claude Managed Agents (beta) session, you might see a `user.message` with no processing time and a `user.custom_tool_result` that has one at once. The message is waiting behind earlier events and gets its timestamp when processing finishes. The tool result belongs to a group of three events handled on receipt, together with `user.define_outcome` and `user.tool_result`, so it never appears unstamped. The timestamp in question is `processed_at`.